**Why an approval-required tool doesn't always prompt in the desktop app**

A claude.ai connector tool that your organization wants approved on each call can follow the session's normal permission rules, without a forced prompt every time, when Claude Code runs in a local or SSH session of the Claude desktop app. The reason is that the organization's `ask` control isn't passed to Claude Code there. Withholding a tool does work in those sessions: anything marked `blocked` is held back by the desktop app ahead of delivering the connector.